**How to configure and handle in-meeting chat with Zoom RTMS**

These steps follow the RTMS media types reference in the Zoom plugin, a partner-built Claude plugin kept in Anthropic's knowledge-work-plugins repository. In that reference, chat means in-meeting chat messages, delivered as JSON text.

**1. Find the chat key in the configuration.** The reference's complete example puts every media setting in a single object called `mediaParams`. Chat is one of its five keys, alongside `audio`, `video`, `deskshare` and `transcript`. The name `deskshare` is the key for screen share, which is set up apart from `video`.

**2. Set the content type.** The example's chat block has a single field:

```javascript
chat: {
  content_type: 5   // TEXT
}
```

The value 5 is the text content type, `MEDIA_CONTENT_TYPE_TEXT`. The `transcript` block uses the same value.

**3. Register a handler for the `chat` event.** `RTMSManager.on` takes the event name and a callback. For chat, the callback destructures three properties: `text`, `userName` and `timestamp`.

```javascript
RTMSManager.on('chat', ({ text, userName, timestamp }) => {
  console.log(`[Chat] ${userName}: ${text}`);
  saveChatMessage(userName, text);
});
```

**4. Note what the example handler does with each message.** It performs two actions. First it writes a console line made of the prefix `[Chat]`, the user name, a colon and the message text. Then it stores the message by calling `saveChatMessage(userName, text)`. The `timestamp` property is available inside the callback, although the example passes only the name and the text to the save call.